**Q: The Claude Code manifest for GHES has several read-only scopes. What are they for? Organization members surprised me.**

The GitHub App manifest for Claude Code on GitHub Enterprise Server (Team and Enterprise plans) has five read permissions:

- **Actions** provides CI status for auto-fix.
- **Commit statuses** provides CI status from providers that report commit statuses instead of check runs.
- **Merge queues** covers reading the commits in a merge queue and receiving `merge_group` events.
- **Metadata** is required by GitHub for every app.
- **Organization members** is there to match the Claude GitHub App on github.com, which uses that permission to check a connecting user's organization role when linking an installation.